**Q: Tools and permission modes in the Claude Agent SDK seem like the same thing to me. What's the difference?**

They answer two different questions. Tools control what your agent can do: for example, `Read`, `Glob` and `Grep` support read-only analysis, `Edit` modifies code, and `Bash` runs terminal commands. Permission modes control how much human oversight you want: for example, `acceptEdits` auto-approves file edits.

Both are configured on the agent's options object. The mode goes in `permission_mode` (Python) or `permissionMode` (TypeScript). The `tools` option limits which built-in tools the agent has. A third setting, `allowed_tools` (Python) or `allowedTools` (TypeScript), pre-approves the tools it lists, and the agent can still call other tools, subject to the permission mode.